# Glossary of core terms in Claude Managed Agents (beta)

**Agent.** The persisted configuration that sessions refer to. `POST /v1/agents`, or `agents.create()` in the SDKs, is where `model`, `system`, `tools`, `mcp_servers` and `skills` are set. The call is made once, and two values from the result should be kept: `agent.id` and `agent.version`.

**Session.** One run of an agent, started with `POST /v1/sessions` (`sessions.create()`). Communication goes in both directions: the session streams events back to the developer, and the developer sends user messages and tool results in.

**Agent reference.** The `agent` field of a session request, which takes one of two forms. In TypeScript:

```typescript
agent: "agent_abc123"                  // string shorthand, uses the latest version
agent: { type: "agent", id, version }  // pins an explicit version
```

**Container.** The workspace provisioned for each session. Tool execution happens here, which covers bash commands, file operations and code.

**Orchestration layer.** The Anthropic layer on which the agent loop runs. It is distinct from the container, which hosts the tools.

**Session update.** A `sessions.update()` call. It changes `tools` or `mcp_servers` on one running session and leaves the agent object untouched. `vault_ids` is outside its reach, because that field attaches only when the session is created.

**Beta header.** `managed-agents-2026-04-01`, which enables agents and sessions. The SDK sets it automatically on `client.beta.agents.*` and `client.beta.sessions.*` calls.